**Look at what was refused before reapplying**

The thing Google Cloud rejected points to the fix when a customer-owned storage setup for Enterprise Frontier Safeguards (beta) stops partway. A key or bucket blocked by an organization policy sends you to check your other policies. A grant that couldn't be given to Cloud Storage or to one of Anthropic's accounts sends you to allow the accounts. In both cases the change comes first, and the last step is another `terraform apply` of the setup file.